**Q: The priciest model must have the freshest knowledge, right? So Claude Mythos 5 beats Sonnet 5.6 on recent events?**

It's the other way around. The figure to compare is the reliable knowledge cutoff, meaning the date through which a model's knowledge is most extensive and reliable. For Claude Mythos 5 that date is Jan 2026, and its training data cutoff is Jan 2026 as well. Claude Sonnet 5.6 and Claude Opus 5.6 have a reliable cutoff of Oct 2026, while Claude Fable 5.2 and Claude Haiku 5.5 sit at Jun 2026. Among these five models, Claude Mythos 5 has the earliest reliable cutoff even though it has the highest base price, at $10 / $50 per million input / output tokens.